An IT administrator is writing an onboarding note for staff on the company's Claude Enterprise plan. His draft says that conversations started with the ghost icon "disappear completely as soon as you close them."

The sentence needs correcting. The ghost icon starts an incognito chat, a temporary conversation that isn't saved to the employee's chat history. On Team and Enterprise plans, incognito chats are nevertheless retained for 30 days for safety, or longer in accordance with the organization's data retention policy.

An accurate version of the note would read: "Incognito chats don't appear in your history and can't be reopened after closing. They are retained for 30 days, or longer if our data retention policy says so." He should check the organization's policy before stating a specific period.